Before she briefs her colleagues, an IT operations trainer at a university wants a clear list of the areas where Claude's link to the paging system offers tools for both looking things up and making changes.

The PagerDuty connector in the Claude marketplace lists its tools by name, and seven areas come as a pair, with one browse tool and one manage tool each:

- Incidents: `browse_incidents` and `manage_incidents`
- Services: `browse_services` and `manage_services`
- Schedules: `browse_schedules` and `manage_schedules`
- Teams: `browse_teams` and `manage_teams`
- Event orchestrations: `browse_event_orchestrations` and `manage_event_orchestrations`
- Alert grouping: `browse_alert_grouping` and `manage_alert_grouping`
- Status pages: `browse_status_pages` and `manage_status_pages`

The naming is regular, so the trainer can teach it as one pattern: the prefix `browse_` or `manage_`, followed by the name of the area. These seven pairs account for fourteen of the eighteen tools on the connector's list.